An IT administrator at a logistics company with offices in Jakarta, Seoul, Milan and Mumbai wants to know whether staff in each city can see Claude's menus in their own language before he writes the onboarding note. The Claude web and desktop apps support 11 interface language options: English, French, German, Hindi, Indonesian, Italian, Japanese, Korean, Portuguese (Brazilian), Spanish (Latin America) and Spanish (Spain). That list covers Indonesian for Jakarta, Korean for Seoul, Italian for Milan and Hindi for Mumbai. His note can tell employees to click the profile icon in the lower left corner, open the "Language" section and pick from those options. Anyone whose language is not on the list can still chat with Claude in any language.